After a meeting has been created with Zoom cloud recording, two jobs remain: subscribing to the `recording.completed` event and fetching the files. Fetching goes through Zoom's recordings APIs, using `GET /meetings/{meetingId}/recordings` or `GET /users/{userId}/recordings`. The Meeting SDK Bot (Linux) guide of the Zoom plugin in anthropics/knowledge-work-plugins routes the event to the `zoom-webhooks` skill and the downloads to the `zoom-rest-api` skill.